Every Friday, a freelance bookkeeper walks Claude through the same steps for a weekly client summary: which figures come first, how to group them, how to word the closing note. He is tired of explaining the routine from scratch and wonders whether Claude can be taught it.

Skills exist for this purpose. A skill is a way to teach Claude a repeatable workflow tailored to how a particular person works, and the bookkeeper's Friday routine is that kind of workflow. Anthropic introduced skills in October. It followed on December 18, 2025 with an update aimed at organizations and partners, which added central management for admins, a directory of partner-built skills, and an open standard. To make his own skill, the bookkeeper can describe what he wants and have Claude help build it, or write the instructions directly.